**Annotations on MCP resources**

Annotations are optional hints in the Model Context Protocol (MCP), specification version 2026-07-28, that tell clients how to use or display a resource. Resources, resource templates and content blocks all support them. There are three: `audience`, `priority` and `lastModified`.

```json
{
  "annotations": {
    "audience": ["user"],
    "priority": 0.8,
    "lastModified": "2025-01-12T15:00:58Z"
  }
}
```

A client can use them to filter resources by intended audience, to prioritize which resources to include in context, and to display modification times or sort by recency.